**Recognizing IDs in Claude Enterprise usage data**

A value like `U0123ABCDEF` in the Claude API's legacy Claude Enterprise token usage report is a Slack user ID rather than a claude.ai user ID, and it appears in `claude_tag_user_id` for Claude Tag (Claude in Slack) usage. A value like `C0123ABCDEF` is a Slack channel, found in `slack_channel_id`. The string `rbac_group_012rppKaSVsmTo6NqRDXQXNF` names an RBAC group (team) in `rbac_group_id`, and `org_013FP9SaFPBg7Kw7fetjn6cF` identifies the organization in `organization_id`. All four samples come from `GET /v1/organizations/analytics/usage_report` (scope `read:analytics`), which new integrations should skip in favor of `GET /v1/organizations/analytics/usage`.